A consultant named Rafael has one week to document a nonprofit's analytics project for its incoming staff. The models are only part of the picture, and he needs a way to find the other pieces of the project and trace how they connect, ideally from within Claude.

The dbt plugin in the Claude marketplace is meant for discovering dbt projects directly from Claude, and its listing includes seven tools that reach beyond models:

```
get_lineage
get_all_sources
get_all_macros
get_macro_details
get_exposures
get_exposure_details
get_seed_details
```

Their names point to the parts of a dbt project they cover: lineage through `get_lineage`, sources through `get_all_sources`, macros through `get_all_macros` and `get_macro_details`, exposures through `get_exposures` and `get_exposure_details`, and seeds through `get_seed_details`. Rafael can add the plugin at claude.com/marketplace/plugins/dbt with "Add to Claude."